The style guide for reports from Anthropic's clinical-trial-forecast skill targets whatever audience the request names, and by default drug-development decision makers and clinical-development specialists. It therefore supplies context for a specialist instead of a primer, and concepts such as an estimand or non-responder imputation go unexplained. Abbreviations are defined once, where they first appear, with no glossary. Only standard terms of art are allowed, for example Phase 2 dose-ranging study, pivotal trial, estimand and ITT. Invented labels such as "decision trial" or "go bar" are never used.